During a move between logging vendors, a site reliability engineer wipes the old destination, enters the new one, and is surprised twice. Prompt text from sessions opened earlier lands at the new vendor, and the old server still gets traffic.

Both effects can follow the **Clear** button in Cowork's OpenTelemetry monitoring (Team and Enterprise plans). The button sits under **Monitoring** in **Organization settings > Data and privacy** and removes the settings for the collector, the server that receives events.

Chats and Cowork cloud sessions that are already running can keep sending events, with content, until they stop running. They can send them even to a collector saved in the meantime, which explains the prompt text at the new vendor. Cowork sessions that already started on a user's computer can keep sending events to the removed collector, which explains the old server's traffic.